**Briefing: Anthropic's context management release of September 29, 2025**

*What was released.* On September 29, 2025, Anthropic added two capabilities for managing agents' context to the Claude Developer Platform: context editing and the memory tool. Anthropic referred to the pair as context management. It said that, used with Claude Sonnet 4.5, its latest model at that date, the two features let developers build agents that handle long-running tasks at higher performance, without hitting context limits and without losing critical information.

*Why Anthropic built it.* The company's stated reason was a problem with production agents. As they take on more complex tasks and generate more tool results, they often exhaust their effective context windows. Developers were then left with two poor options: cut the agent's transcript, or accept degraded performance.

*What Anthropic claimed for the model.* The announcement called Claude Sonnet 4.5 "the best model in the world for building agents." It said the new features open up long-running work such as processing entire codebases, analyzing hundreds of documents, or maintaining extensive tool interaction histories.

*What Anthropic measured.* On an internal evaluation set for agentic search, made up of complex, multi-step tasks, Anthropic reported two gains:

- The memory tool combined with context editing improved performance by 39% over baseline.
- Context editing alone delivered a 29% improvement.

*Where it was available.* At launch, both capabilities were in public beta. Developers could use them on the Claude Developer Platform natively, in Amazon Bedrock, and in Google Cloud's Vertex AI.